The **Configure** button for Enterprise Frontier Safeguards (EFS, beta) appears on the Programs page of the Claude Console when a Claude Platform organization has access to EFS. For customer-owned storage on Google Cloud Storage, also open the Data retention page, select **Organization** at the top, and find **Connect storage**. Confirm that **Google Cloud Storage** can be selected under it. If it can't, contact your Anthropic account team before part 1 of the setup, the check of Google Cloud organization policies.